An organization on legacy zero data retention (Legacy ZDR) can't use Claude Fable 5.2 or Claude Mythos 5.2 under that arrangement without express authorization from Anthropic. Each of these models comes with a data retention requirement of 30 days. Anthropic classes both Claude Fable 5.2 and Claude Mythos 5.2 as Covered Models.